The `notifications/tasks/created` notification in the Model Context Protocol (MCP) proposal SEP-1686 (created 2025-10-20) exists to resolve a race condition. A requestor, the party that sent a task-augmented request, might try to poll before the receiver has finished creating the task. By sending the notification immediately after creation, the receiver signals that the task is ready to be queried with `tasks/get`, the request that returns a task's state. SEP-1686 is a historical record of the experimental tasks feature in the `2025-11-25` specification and does not reflect later protocol changes.